**Writing a request for an MCP server's prompt list**

A client that wants to see a server's prompts and prompt templates can send parameters holding nothing but request metadata. That `_meta` object carries `io.modelcontextprotocol/protocolVersion`, `io.modelcontextprotocol/clientInfo` and `io.modelcontextprotocol/clientCapabilities`. With `jsonrpc` set to `"2.0"` and an `id` added, the message below is a `prompts/list` request of Model Context Protocol (MCP) version 2026-07-28, typed as `ListPromptsRequest`.

```json
{
  "jsonrpc": "2.0",
  "id": "list-prompts-example",
  "method": "prompts/list",
  "params": {
    "_meta": {
      "io.modelcontextprotocol/protocolVersion": "2026-07-28",
      "io.modelcontextprotocol/clientInfo": {
        "name": "ExampleClient",
        "version": "1.0.0"
      },
      "io.modelcontextprotocol/clientCapabilities": {}
    }
  }
}
```